# Design note: persisting conversations that contain advisor results

**Goal.** A chat backend on the Claude Messages API saves conversations and replays them in later requests. It uses the advisor tool (beta, header `advisor-tool-2026-03-01`), through which an executor model gets guidance from a stronger advisor model. This note fixes how `advisor_tool_result` blocks are stored.

**Store the raw block.** Later requests must carry each result block unchanged, whichever form the advice takes. The stored JSON is therefore the record used for replay, and any other column is derived from it. No decryption step exists in the backend, because the server decrypts encrypted advice for the executor.

**Derived columns.**

| Column | Read from | Empty when |
| --- | --- | --- |
| `variant` | `content.type` | never |
| `advice_text` | `content.text` | the advice is encrypted or the call failed |
| `advisor_stop` | the result's `stop_reason` | the tool definition had no `max_tokens` |

**Why `variant` is per block.** For a successful call, `advisor_result` marks plaintext and `advisor_redacted_result` marks encrypted advice held in `encrypted_content`. Plaintext comes from Claude Opus 4.8, Claude Opus 4.7, Claude Opus 4.6, Claude Sonnet 5 and Claude Sonnet 4.6. All other advisor models return the encrypted form. One conversation can hold both if its advisor changes, so readers branch on each block's type.

**Why `advisor_stop` is nullable.** Both variants include `stop_reason` only when `max_tokens` is set on the advisor tool. It then reports why the advisor sub-call ended, using the top-level `stop_reason` values.

**Open risk.** The advisor's `model` sits inside the tool definition, so resuming a saved conversation with another advisor edits `tools`. Conversations containing thinking blocks need care before such a switch.